**`--remove-session-state` (Claude Code self-hosted runner)**

`--remove-session-state` is a flag for the `claude self-hosted-runner` command, added in Claude Code 2.1.268. With the flag given, the runner deletes each session's per-session directories under `<base-dir>/_sessions/` when that session ends. It is off by default, so the deletion happens only when the flag is passed.

```bash
claude self-hosted-runner --remove-session-state
```